**From checkout to release with the Eksplane plugin: four steps**

The Eksplane plugin in the Claude marketplace lists its AWS tasks as setting up the platform, adding environments, onboarding applications and deploying. Each task has its own skill, as described in the plugin's listing.

1. **Install the platform with `setup`.** Starting from a fresh checkout, this skill installs the Eksplane AWS/EKS platform. It covers account prerequisites, cluster configuration, the network, the bastion and the private cluster.

2. **Create an environment with `add-environment`.** This skill works on a cluster that already exists. The environment can be dev, staging, demo, test, sandbox, prod or `<name>-recovery`. The skill copies the configuration and fills it in, gives the environment state keys of its own, and then checks and previews it.

3. **Prepare the application with `onboard-app`.** Getting an application ready for Eksplane involves its Dockerfile, the workload Helm chart and values (Helm packages applications for Kubernetes), an ECR repository (Amazon's container image registry), and the paired CodeBuild image/release projects in `app_deploy`. CodeBuild is the AWS build service.

4. **Apply and ship with `deploy`.** The skill previews changes using the deploy scripts and applies those for non-production. Production is handed to the operator. After that, it runs the CodeBuild image build before the release.

Steps 3 and 4 meet at CodeBuild: onboarding prepares the paired image and release projects, and deployment runs the image build ahead of the release.